Toasts, modals and inline messages are feedback; tables, cards and lists are data display; sidebars, tabs and breadcrumbs are navigation; and input groups, validation and submission are forms. Each of these four groups is a kind of UI pattern, meaning a common solution assembled from components. The grouping appears in the design-system skill, which Anthropic includes in the Design plugin of its knowledge-work-plugins repository.